**Giving the Anthropic client an API key**

A developer who creates an Anthropic client has two ways to supply the API key. Leaving the key out of the client setup makes the client fall back to an environment variable, which is named `ANTHROPIC_API_KEY`. Handing the key over explicitly at initialization is done through the parameter called `api_key`. The evaluation output recorded in the Claude Cookbook's RAG (Retrieval Augmented Generation) guide, published July 2, 2024, confirms both methods in two separate graded questions.